**Where between-call notes appear**

A developer looking for the notes an agent wrote between tool calls may find them inside thinking blocks in the Claude API response. The placement depends on the model in use and does not apply to every Claude model. It is the behavior of models that write progress updates, and it is worth knowing before testing an instruction to drop that commentary.